An astronomy Q&A site routes each question to a different Claude model, and its routing table has grown over time. The maintainer now wants visitors to see a recap of Claude's reasoning ahead of each answer and must find out which rows of the table can offer it.

The Claude API feature is streaming thinking summaries, requested by setting `display` to `"summarized"` in the `thinking` field. These model IDs support it:

- Opus: `claude-opus-5-6`, `claude-opus-5-5`, `claude-opus-5`, `claude-opus-4-8`, `claude-opus-4-7`, `claude-opus-4-6`, `claude-opus-4-5-20251101`
- Sonnet: `claude-sonnet-5-6`, `claude-sonnet-5-5`, `claude-sonnet-5`, `claude-sonnet-4-6`
- Haiku: `claude-haiku-5-5`, `claude-haiku-4-5-20251001`
- Fable: `claude-fable-5-2`, `claude-fable-5-1`, `claude-fable-5`
- Mythos: `claude-mythos-5-2`, `claude-mythos-5-1`, `claude-mythos-5`, `claude-mythos-preview`

The maintainer compares each routed ID with this list of twenty. Timing differs for two entries: Claude Opus 5.6 and Claude Sonnet 5.6 send the summary after the reasoning ends, so visitors on those routes wait through a pause before it prints.